**`allowedTools` versus `permissionMode` for MCP access**

`allowedTools` is the preferred way to give Claude access to Model Context Protocol (MCP) tools in the Claude Agent SDK, ahead of permission modes. A wildcard entry grants exactly the chosen server and nothing more. `permissionMode: "acceptEdits"` does not auto-approve MCP tools; it covers only file edits and filesystem Bash commands. `permissionMode: "bypassPermissions"` does auto-approve them, but it also disables most other safety prompts, which is broader than necessary.

```typescript
allowedTools: ["mcp__github__*"] // TypeScript: the github server only
```